Fatima maintains an open-source library and asks a backend agent to clone a large repository and work through it. After a few minutes her chat app reports that the tool call gave up, although the agent was still working.

She is using the Managed Agents MCP server quickstart (TypeScript, anthropics/claude-quickstarts). Its `wait_for_idle` tool blocks, and its deadline is real: a timer drops the stream at `timeout_sec` even if the session emits nothing. When an agent runs for minutes, however, the MCP client may time out the tool call first.

Two mitigations are offered. The first is to pass a smaller `timeout_sec` and loop, since `status: "timeout"` comes with `last_event_id` and the tool can be called again. The second is to have Claude poll with two tools:

```
get_session
list_events(after_id=...)
```

Either approach replaces one long blocking call with several shorter ones.